A monitoring dashboard at a fitness-class scheduling app shows a reporting job on the same machine where agents execute code in plain containers. The operator had asked teammates in chat to stay off that node, and the Kubernetes scheduler placed the job there anyway.

When self-hosted Claude Managed Agents runs sandboxes under `runc`, the standard container runtime, the sandbox nodes must run no other workloads. Agents' commands share the node's kernel under `runc`, so a kernel flaw can give an agent control of the node and every pod on it.

Each sandbox node gets two markers:

- the label `cma.anthropic.com/sandbox-node=true`
- the taint `cma.anthropic.com/sandbox-node=true:NoSchedule`

The taint keeps other pods off the node. The label is what the `nodeSelector` in the `runc` RuntimeClass matches, so that sandbox pods are placed on those nodes.